A role of your own, for instance the one that runs Terraform, can be refused by an Enterprise Frontier Safeguards (EFS) S3 bucket purely because of its name. The bucket policy in Anthropic's setup rejects roles that begin with a particular prefix unless they belong to the bucket's AWS account, carry no path and follow the pattern `anthropic-efs-<20-character digest>-…`, where the digest is derived from the setup's ids and bucket name. To avoid the refusal, name and path your roles without `anthropic-efs-`.